**Q: Our store's Microsoft Clarity conversion map links clicks on one banner with purchases. I assume the conversion map skill from Automations.app will confirm that the banner is what drives those sales?**

That assumption is mistaken. The skill is `clarity-conversion-map-contract`, in the Clarity Insights Skills - Automations.app plugin on the Claude marketplace, and its listing says that it applies guardrails against causal claims. It interprets Microsoft Clarity e-commerce conversion maps and the associations between a clicked area and an outcome, so a link between your banner and purchases is read as an association. Two other rules shape its reading: it uses the exact definitions that Clarity displays, and it keeps revenue denominators separate.